**Comparing three structural skills in the Agility CMS plugin for Claude**

The Agility CMS plugin in the Claude marketplace includes six skills: brand-voice, build-frontend, build-pages, content-modeling, edit-content and get-started. Three of them deal with how a site is put together, and each works on a different layer.

| Skill | What it works on | What it does |
|---|---|---|
| content-modeling | The structure of an Agility CMS instance | Explains, designs or changes it |
| build-pages | The page structure of an Agility CMS site | Explores and changes it |
| build-frontend | A website front end that reads content from Agility CMS | Builds or fixes it |

The scope of content-modeling takes in content models, component models, page models, fields and containers. It is intended for a developer or architect who asks how content is structured.

With build-pages, the subject is the pages themselves. A user turns to it to see the page tree or sitemap, to read a page, to create a page or folder, or to add components, also called modules, to a page.

Fetching content and pages falls to build-frontend, as does rendering components, linked lists, images and rich text. Caching and revalidation on publish are also part of that skill.

Components appear in all three skills in different roles: content-modeling covers component models, build-pages places components on a page, and build-frontend renders them on the website.